Nikhil, a build engineer, wrote a nightly script that calls Claude Code with the `-p` flag and asks for several independent reviewers who debate each other. He set `CLAUDE_CODE_EXPERIMENTAL_AGENT_TEAMS=1` in the job's environment, yet no such group ever forms.

The setting is correct; the mode is the obstacle. Agent teams, the experimental Claude Code feature in which a lead session coordinates independent teammates, require an interactive session to spawn teammates. In non-interactive mode with `-p`, Claude does not spawn them. Rewriting the script with the Agent SDK would not help, because Agent SDK sessions fall under the same rule.

In those sessions, a subagent that Claude names runs as an ordinary subagent, a helper that returns its result to the caller, even with agent teams enabled. Nikhil can accept subagents for the nightly job or run the team review in an interactive Claude Code session.